**Can we skip our own image review, given that the worker connects to Anthropic anyway?**

*I figured a tampered base image would get rejected when our self-hosted Claude Managed Agents (beta) worker starts pulling work.*

Keep the review. Anthropic doesn't look at your sandbox image or your runtime, so it has nothing to verify the worker build against. If a supply-chain compromise lands in the image, for example through that base layer, it can't be detected from Anthropic's side.

Image quality and runtime hardening belong to you when you self-host. Good practices include dropping Linux capabilities you don't need, running as a non-root user and making the root filesystem read-only. Restrict outbound traffic to the endpoints your tools require, too: without egress limits, a compromised tool execution can reach arbitrary external hosts.